**Q: What are the steps in the quote-build date check? Order, please.**

The delivery-date check in the quote-build skill of the Claude for Manufacturing plugin has five steps, worked through in this order:

1. The work content the job adds, as setup plus run hours by work centre.
2. What is already loaded on those same work centres between now and the requested date.
3. Material lead time.
4. Outside processing lead time, such as sending a lot out for black oxide.
5. Whether the requested date survives all four of the above.

The first two steps compare new hours against committed hours on the machines, the next two cover waits that machine capacity cannot shorten, and the last gives the verdict.